An uncited figure, or a comparison that mixes fiscal periods without saying so, fails review in a competitive analysis deck built with Anthropic's financial-services agents. Claude is instructed to verify that each number carries a citation and that metrics share one fiscal period, with any exception flagged. Both requirements sit in the content group of the quality checklist in the competitive-analysis skill, which is part of the Market Researcher agent plugin on GitHub.